Two good entries and one bad entry in a Claude workspace rate limit update add up to no change at all, since the Rate Limits API validates the full request first and answers with a 400 error. An archived workspace draws the same code. A workspace that can't be found, or a `rate_limit_id` for a group the workspace can't use, draws a 404 instead. These are the error rules of the Set Workspace Rate Limits endpoint.